# How to let a team member run smart reports in Claude Enterprise

Smart reports show how your organization uses Claude. These steps give a non-admin member, called a delegate, the ability to run them on a part of the organization that you choose.

**Before you start.** Your organization must be on a Claude Enterprise plan, and "Smart reports" must be turned on in **Organization settings > Capabilities > Analytics**. You must be an Owner or Primary Owner, or hold a custom role that has both the **Analytics** and **Identity & Access** permissions. Without one of these roles, the **Manage access** button isn't shown to you.

1. Go to **Analytics > Smart reports** at claude.ai/analytics/insights.
2. Click "Manage access." The **Who can run reports** screen opens.
3. Under **Add people**, type a name or email and pick the person. They must be on the **Custom roles** access level.
4. Find them under **People with access**. In the **Can run reports on** column, choose their scope: the groups, departments or cost centers they may report on.
5. Wait for the word "Saved." Every change is stored as soon as you make it, but a newly added person has nothing stored until you pick a scope.
6. Click "Close." If the screen asks "Close without saving?", someone still lacks a scope or their last change couldn't be saved.
7. Tell the person yourself, because delegates aren't notified. They reach the feature by clicking their name in the lower left corner in Claude and going to **Analytics > Smart reports**.